**Q: Where do credentials go in Claude Managed Agents? I've got MCP server auth plus an API key for a CLI. I thought vaults were only for MCP.**

Vaults handle both. A vault in Claude Managed Agents (beta) stores credentials, including MCP auth and API keys for CLIs and SDKs. The credential types are `mcp_oauth`, `static_bearer` and `environment_variable`.

For the CLI's API key, `environment_variable` is the type to pick, since it serves non-MCP APIs and CLIs that need a secret. Vaults and credentials are enabled by the `managed-agents-2026-04-01` beta header, and the SDK adds it automatically on `client.beta.vaults.*` calls.